After replacing the key for a map tile service, a developer at a drone surveying firm wants a script that fetches the key Claude uses in Slack and compares it with the new one, character by character.

That comparison can't be built on the Claude Tag API. The key is stored as a credential in a Bundle, a named set of access such as connectors, repositories, plugins, credentials, and domains. No endpoint returns a credential's secret, so neither listing Bundles nor retrieving one by its `capp_` ID will yield the value. The `read:claude_tag` scope on an Enterprise Admin API key does not change this. Credentials for outside services are among the parts of a Bundle that the API can change, so the developer can make a change but cannot read the secret back. The API is in beta and serves Claude Enterprise organizations only.